A competition coach named Tobias keeps each hard olympiad-style problem in its own text file and wants every attempt stored in a separate folder so the results do not overwrite each other.

The solo skill of the math-proof plugin for Claude Code lets him choose the folder. The command takes either the problem written out or the path of a file that holds it, and an optional `DIR=` token at the very start sets the run directory, the folder where the run keeps its files. A path containing spaces must be quoted.

```
/math-proof:solo DIR="inequality attempt" problems/inequality.md
```

When Tobias leaves the token out, the run directory defaults to `./math-proof-solo` under the current directory:

```
/math-proof:solo problems/inequality.md
```

The general form is `[DIR=run-directory] <problem statement | problem-file>`.